Which Amazon Bedrock route lets a system message set effort through `output_config`? The model decides. Claude Mythos 5.1 is listed under Claude in Amazon Bedrock. Claude Opus 5.6, Sonnet 5.6, Fable 5.2 and Mythos 5.2 are listed under the InvokeModel API. Claude Opus 5.5 and Fable 5.1 are on both. InvokeModel calls must carry this entry in the request body:

```json
"anthropic_beta": ["mid-conversation-output-config-2026-07-01"]
```

That value is the beta for the feature called per-message `effort`.